**`view` on image paths**

`view` in the Claude API memory tool covers more than text. According to the tool description that Claude 4 and later models have for this tool, the command displays image files with the extensions `.jpg`, `.jpeg` and `.png`. Because the memory tool runs client-side, such calls reach your own handler, which should be ready for input like this:

```json
{"command": "view", "path": "/memories/chart.png"}
```

The optional `view_range` line selector applies to text-file views.